**Q: How do I send a whole email thread to the trash with the Zoom Mail API, and can I pull it back out afterwards?**

There is an operation for each direction, and both use `POST`. The Zoom Mail API reference in the Zoom plugin's rest-api skill (anthropics/knowledge-work-plugins) lists them under the Threads tag:

```
POST /emails/mailboxes/{email}/threads/{threadId}/trash
POST /emails/mailboxes/{email}/threads/{threadId}/untrash
```

The first, with operation ID `trash_email_thread`, moves the specified thread to the TRASH folder. The second, `untrash_email_thread`, moves the specified thread out of the TRASH folder. Deleting a thread is listed separately as `delete_email_thread`, which sends `DELETE` to `/emails/mailboxes/{email}/threads/{threadId}`. Paths are relative to `https://api.zoom.us/v2`, and the exact scopes should be checked on the Zoom API Hub page for each operation.